# Recipe: let Claude pick which calls run in the background

A research agent on the Claude Messages API has a `crawl_site` tool. Some crawls take seconds and others take minutes. Async tools suit the long ones: the application replies at once with a running result (a `tool_result` block with `status: "running"`) and sends the outcome later. No field in a tool's definition marks it as async, so the application makes the choice for each call. It could reply this way to every crawl, or only to crawls that haven't finished after a few seconds. This recipe takes a third route and hands the choice to Claude.

**Step 1.** Add an input of your own to the tool, such as `run_in_background`. It's your parameter, and your code gives it meaning. Declare the wait tool in `tools` from the first request:

```json
{ "type": "wait_20261101", "name": "wait" }
```

**Step 2.** When Claude chooses the input, start the job and answer with a running result that includes the job's ID.

```json
{ "type": "tool_use", "id": "toolu_07", "name": "crawl_site",
  "input": { "url": "https://example.com", "run_in_background": true } }
```

```json
{ "type": "tool_result", "tool_use_id": "toolu_07", "status": "running",
  "content": "Crawl c-52 is still running." }
```

Claude needs `c-52` if another tool accepts an ID, for example one that cancels a crawl. With several crawls in progress, put the ID in every late result too, which can help Claude tell the outputs apart.

**Step 3.** Otherwise, run the crawl to the end and send one result. That first result can carry `completed` or `failed`, as for any tool that your application runs, and such a call doesn't need the wait tool.

**Limit.** In batch processing, `tool_result` blocks can't have a `status` field with any value.